**Group over organization rule for plugins on Claude Enterprise**

Group over organization is the rule that a user group's plugin availability replaces the organization-wide setting for that group's members on Claude Enterprise, even when the group's setting is stricter. A member who is only in a group set to **Not available** doesn't get a plugin that's **Required** organization-wide. The reverse works too: a group can be set to **Installed by default** or **Required** for a plugin that's **Not available** organization-wide.